**Design note: attester identity in Security posture data**

On the Security posture page in claude.ai, people attest to security controls, recording that a control is in place, failed, or an accepted risk. The Compliance API exposes who attested in two places, with different contents and different scope rules.

| Location | What it reveals | Scopes that can read it |
| --- | --- | --- |
| Activity Feed activity caused by a person | User ID, email address at the time, request IP address, user agent | `read:compliance_activities` or `read:org_audit`, on a key that covers the organization |
| `attested_by` in the results endpoint, where returned | User ID | Both `read:compliance_org_data` and `read:compliance_user_data`, or `read:org_audit` |

Two timing properties matter for the design. Feed values remain readable after the person leaves the organization or their account is deleted. The `attested_by` field reaches backward, covering attestations that were made before you had access.

Removing the organization does not erase the trail either. Its attestation activities stay in the Activity Feed, whose retention period is 6 years. What deletion does end is the organization's own keys, which stop working at that point.

A key that holds `read:compliance_org_data` without `read:compliance_user_data` or `read:org_audit` can call the results endpoint but does not meet the requirement for reading `attested_by`. That suits a dashboard that shows ratings and has no use for names.

All of these identity values are personal data, and any copy that you collect persists beyond the person's membership. The people who attest should be told before collection begins.